Omar maintains the gateway through which a law firm's model requests pass, and the gateway splits costs by reading a request header. Users already tag their projects by matter, but the gateway sees one fixed value for everyone.

In Claude Desktop on 3P (third-party deployments), an entry of the beta `usageTags` key (since version 18.57950.0) can set `header`. Each model request that has the tag then also carries the tag's value in that header:

```json
{
  "usageTags": [
    { "name": "matter", "header": "X-Matter" }
  ]
}
```

A request without the tag keeps the value that `inferenceCustomHeaders` ("Custom inference headers") gives the header, so Omar can set a catch-all value for `X-Matter` there and untagged requests will carry it. One exception affects his totals: Code sessions that a launcher starts never send the tag in the header.